Suppose your company signed up for Claude Platform on AWS from one AWS account but keeps its storage in another. Customer-owned storage for the Enterprise Frontier Safeguards beta allows this. While connecting the bucket, overwrite the prefilled sign-up account number with the ID of the storage account. That value sits under **AWS account ID** in the **Connect storage** dialog of the Claude Console. One more condition remains before workspaces can use the bucket: a passing result from **Test setup**.